**How many people at Syracuse University got access to Claude, and was it only students?**

It was not limited to students. According to Anthropic's Claude Enterprise customer Q&A "Why Syracuse University gave Claude to 30,000 students, faculty, and staff," the rollout covered every student, every faculty member and every staff member at the university, which comes to 30,000 people. Jeff Rubin, Syracuse's Senior Vice President and Chief Digital Officer, led the effort, and the Q&A describes it as taking place over the two years before the interview. So the figure of 30,000 counts the whole university community, not enrollment alone.